**Q: A friend told me the London keynote at Anthropic's developer event started with a story about Pokémon cards and a calculator. What was that about?**

That was Boris Cherny, Head of Claude Code, who opened the Code w/ Claude London 2026 keynote by describing the first time he felt the "magic" of coding. In secondary school he wrote programs on a TI-83 calculator that solved his math homework and tests. He also taught himself HTML so that his eBay listings for Pokémon cards would sell better. According to Anthropic's recap of May 26, 2026, he learned by tinkering, and it was exciting when something ran.